**Support reply: Claude Mythos, per-message effort and AWS**

*Customer question:* We build on Claude Platform on AWS and want to use a Claude Mythos model with per-message effort. Can we? And if we rebuild on Managed Agents later, does the feature come with us?

*Reply:* Per-message effort is the beta Messages API feature that changes the effort level mid-conversation through a `system` message with `output_config.effort`. Claude Platform on AWS lists eight models for it: Claude Fable 5.2, Fable 5.1, Opus 5.6, Opus 5.5, Opus 5, Sonnet 5.6, Sonnet 5.5 and Haiku 5.5. That is the Claude API's ten-model list with Claude Mythos 5.2 and Mythos 5.1 removed.

To pair Mythos with this feature on AWS, use Bedrock, and match the version to the offering:

- Amazon Bedrock lists Claude Mythos 5.1, alongside Claude Fable 5.1 and Claude Opus 5.5.
- Amazon Bedrock (`bedrock-runtime`) lists Claude Mythos 5.2, alongside Claude Fable 5.2, Fable 5.1, Opus 5.6, Opus 5.5 and Sonnet 5.6.

Neither Bedrock list contains both Mythos versions. The only models that the two lists share are Claude Fable 5.1 and Claude Opus 5.5. Outside AWS, both Mythos versions have the feature on the Claude API, Google Cloud and Microsoft Foundry (hosted on Anthropic), but not on Microsoft Foundry (hosted on Azure).

As for your second question, Managed Agents does not offer per-message effort. There you would set effort for a session by overriding the agent's model settings.